`disableNonessentialTelemetry` decides whether Claude Desktop on third-party (3P) needs its non-essential telemetry hosts. While it is `false`, the perimeter firewall must allow two of them. `claude.ai` receives analytics events. `api.anthropic.com` receives Claude Code usage telemetry and serves Anthropic's list of plugins, which Claude Code checks for plugin updates. With the Gateway or Claude API inference provider only, `api.anthropic.com` additionally serves Anthropic's list of MCP servers, which Claude Code reads when it starts.